**`stop_reason` `tool_use` with an unfinished server call**

`tool_use` as the `stop_reason` of a Claude Messages API response that has an unfinished server tool or MCP connector call means you answer the response's `tool_use` blocks in one `user` message, as usual. With async tools, a first result can be a running result, which says the call is still running. Late results of earlier calls can go in the same message. Don't hold a wait call, which is Claude's call to the wait tool.